**Q: Long prose section in a `k12-lesson-differentiation` document. What's the limit?**

About half a page of continuous prose. The density rules in the output contract of Anthropic's `k12-lesson-differentiation` skill say that a section running past that length must be restructured. Three fixes are named: convert it to a table, convert it to bullets, or split it into two sections. Timing matters too, since the restructuring has to happen before any document is made. Like the other density rules, this one is a hard requirement for every document the skill produces, not only the student pages.